### Run it, ask someone, or leave it alone

Three outcomes are possible when an agent in Claude Managed Agents calls a custom tool: the client runs it, seeks approval first, or does nothing. The code for running and approving is yours to write, for example as Python functions `call_tool(name, input)` and `approved_by_user(name, input)`, fed from `event.name` and `event.input`. Which outcome applies is stated on the `agent.custom_tool_use` event, in the `evaluated_permission` field, whose value is allow, ask or deny:

```python
if event.type == "agent.custom_tool_use":
    print(event.name, event.input, event.evaluated_permission)
```